`REVIEW.md` in anthropics/anthropic-sdk-go (the Anthropic SDK for Go) has a casing rule for new hand-written public names, parameters and options, and a word in the wrong case is reported as Important. In PascalCase and camelCase, an initialism must be in capitals unless it starts a camelCase name. A product name that isn't an initialism must keep its capitals.

```
APIKey   initialism in capitals
UserID   initialism in capitals
GitLab   product name keeps its capitals
```

The rule is waived when the name overrides or implements an existing one, or is the same option on another client.